**Q: `claude gateway` used to print a warning about one of my `desktop:` policy keys and carry on. Now it won't start at all. What's going on?**

The warning became a hard stop in Claude Code 2.1.300, released October 14, 2026. When a `desktop:` policy key is one that Claude Desktop cannot use from a gateway, `claude gateway` now stops at start and names the offending key. Earlier versions started anyway with only a warning, which is what you remember. Read the key named in the startup message, take it out of the `desktop:` policy since Claude Desktop can't use it from a gateway, and run `claude gateway` again.